A grant-writing assistant for small nonprofits calls Claude through Vertex AI. To score its drafts, the developer pasted in a judging function from a side project that talks to the first-party Anthropic API, client setup and model ID included.

That function needs rewriting. A Claude app can reach Claude through the first-party Anthropic API, Claude Platform on AWS, Amazon Bedrock, Vertex AI or Foundry. In an eval (inputs, a runner that executes the app on each one, and a grader), any code in the runner must use the same provider's client class and model-ID format as the app under test. The rule covers judge calls, the requests in which a model grades an output.

So she checks the app's entry point for its provider, then builds the judge with the Vertex AI client class and a model ID in the Vertex AI format.